# Describing a Brand Voice in the brand-review Skill

The brand-review skill, run as `/brand-review`, belongs to Anthropic's Marketing plugin in the anthropics/knowledge-work-plugins repository. It checks marketing content against brand standards, and it also supplies frameworks for writing those standards down.

Its starting distinction is between voice and tone. A brand's voice stays consistent wherever the brand speaks. Tone is the emotional inflection applied to that voice, and it adapts to context.

To define or evaluate a voice, the skill positions attributes along seven spectrums, each with two ends:

| Spectrum | One end | Other end |
|---|---|---|
| Formality | Formal, institutional | Casual, conversational |
| Authority | Expert, authoritative | Peer-level, collaborative |
| Emotion | Warm, empathetic | Direct, matter-of-fact |
| Complexity | Technical, precise | Simple, accessible |
| Energy | Bold, energetic | Calm, measured |
| Humor | Playful, witty | Serious, earnest |
| Innovation | Cutting-edge, forward-looking | Established, proven |

Every attribute that a brand chooses is then recorded in four parts. "We are" states what the attribute means in practice, and "We are not" names a common misinterpretation to avoid. Two example sentences follow: "This sounds like" demonstrates the attribute, and "This does NOT sound like" violates it.

The skill's own illustration is the attribute "Approachable". An approachable brand is friendly, clear, jargon-free and welcoming to beginners and experts alike. It is not dumbed-down, overly casual or lacking substance. The sentence offered as a fit is "Here's how to get started — it takes about five minutes." The sentence offered as a violation is "Yo! This is super easy, even a noob can do it lol."